An agronomy startup assumes that giving its crop-report agent a smarter model to call can only help. The plan is to run Claude Opus 5.5 cheaply and ship without a comparison run.

Anthropic's measurements of the advisor tool, a beta feature on Claude Platform, include a case where the score fell. On the Chartography benchmark, Claude Opus 5.5 at `low` effort ran as the executor, the model driving the task, with a Claude Fable 5.1 advisor. The pairing scored 61.7, which was 7 points below the executor alone at the same effort and beyond run-to-run noise. Cost was about the same as the executor alone, and the advisor was consulted on only 1 of 300 tasks.

The startup should run its own tasks twice at the same effort, with and without the advisor tool, and record score, cost and how often consultations happen.